**Q: Adding another internal MCP server behind our Helm-installed Claude Platform tunnel. What do I edit, and are there gotchas?**

Add an entry under `gateway.config.routes` in `values.yaml` that maps a name to the upstream server's URL:

```yaml
gateway:
  config:
    routes:
      search: http://search-mcp.internal:8080
```

The route name becomes the subdomain, so Claude reaches this server at `search.<your-tunnel-domain>`. The server must be running and reachable from the cluster at that URL.

The gotcha is upstream IP validation. Some managed Kubernetes distributions allocate the Service CIDR outside the standard private ranges, so a route that targets an in-cluster Service may also need `gateway.config.upstream.allowed_ips`. MCP tunnels on Claude Platform are in research preview and require requesting access.